# How the Anthropic Java SDK Is Packaged

The Anthropic Java SDK, which calls the Claude API from Java applications, is published as several artifacts, and knowing what each one holds explains most build decisions.

Most projects declare `anthropic-java`. It has no logic of its own and exposes two other artifacts: `anthropic-java-core`, which holds the SDK logic and does not depend on OkHttp, and `anthropic-java-client-okhttp`, which supplies `AnthropicOkHttpClient`.

**Swapping the transport.** Because the core artifact is independent of OkHttp, an application can bring an entirely different HTTP client. The developer declares `anthropic-java-core` in place of `anthropic-java`, writes a class implementing the `HttpClient` interface, and constructs `AnthropicClientImpl` or `AnthropicClientAsyncImpl` with that class.

**Adding a cloud platform.** Cloud support works by addition instead of replacement. Each platform has a separate dependency containing a platform-specific `Backend` implementation. That dependency sits next to the base `anthropic-java` dependency, and the `Backend` object goes to `.backend()` on `AnthropicOkHttpClient.builder()`.

**The JSON layer.** Jackson handles JSON serialization and deserialization. The SDK depends on Jackson 2.19.4 by default and is compatible with 2.13.4 or higher. When it detects an incompatible version at runtime, it throws an exception. One way this happens is a Maven or Gradle config that overrides the default version.

**Surviving ProGuard and R8.** The SDK uses reflection, yet it remains usable with both tools, because `anthropic-java-core` is published with a configuration file of keep rules. ProGuard and R8 should detect and apply the published rules automatically. If necessary, a developer can copy the keep rules by hand.